**What options let a Python Claude Agent SDK agent execute one of my scripts? Code, please.**

List `Bash` and `Read` in `allowed_tools`, then name the script and its inputs in the query. This is the configuration from the Claude Cookbook tutorial "The chief of staff agent" (September 12, 2025):

```python
from claude_agent_sdk import ClaudeAgentOptions, ClaudeSDKClient

MODEL = "claude-opus-5-5"
messages = []
async with ClaudeSDKClient(
    options=ClaudeAgentOptions(
        model=MODEL,
        allowed_tools=["Bash", "Read"],
        cwd="chief_of_staff_agent",
        setting_sources=["project"],
    )
) as agent:
    await agent.query(
        "Use your simple calculation script with a total runway of 2904829 and a monthly burn of 121938."
    )
    async for msg in agent.receive_response():
        messages.append(msg)
```

Bash is the tool that runs Python scripts, and `cwd` points to the subdirectory where the agent is defined. The tutorial's scripts, including `simple_calculation.py` for quick runway and burn calculations, live in `chief_of_staff_agent/scripts`.